**How the token counting endpoint treats `compaction`**

The token counting endpoint of the Claude API pays no attention to the `compaction` parameter, which on a Messages request asks for an on-demand summary (beta `compact-2026-09-04`, select models):

```json
{ "compaction": { "type": "summarize" } }
```

One case breaks that pattern. When the counting request sets `compaction` and its `messages` include an async tool's `tool_result` block with `status: "running"`, the endpoint returns the 400 error that a real compaction request would get for that history.